**Validation error on a `tool_result` after returning a full-size 4K capture**

*Running `computer_toolset_20260801`. I assumed I could declare my display size somewhere and let Anthropic resize the image. Where's that setting?*

No such setting exists. The computer use toolset on the Claude API accepts no display dimensions, and the API performs no downscaling on the images you send back. When an image inside a `tool_result` block (your application's answer to one of Claude's actions) exceeds the model's image size limits, the request is rejected with a validation error.

Resize in your own code so the image already fits before you return it. The rule covers the output of the `zoom` member as well as `screenshot`, so check both handlers. Limits vary by model, so size against the one you call.